`call_tool` is the method of `MCP::Client`, in the Ruby `mcp` gem, that executes a tool on a Model Context Protocol (MCP) server. It takes `name:` and `arguments:`, which come from Claude's tool-use block. The Ruby MCP client tutorial reads the error flag and the output from the `"result"` key of the return value:

```ruby
result = @mcp_client.call_tool(name: tool_use.name, arguments: tool_use.input)
is_error = result.dig("result", "isError") == true
tool_result_content = result.dig("result", "content")
```